# Comparison: `events/stream` on Streamable HTTP and on stdio

Push delivery in the MCP Events extension (SEP-3415, created 2026-10-05, Final) uses the same messages on both MCP transports. Framing, closing and failure detection differ. The SEP captures the accepted design, and the current specification is the authority on requirements.

An event has this shape on either transport:

```json
{"jsonrpc":"2.0","method":"notifications/events/event","params":{"eventId":"evt_001","name":"email.received","timestamp":"2026-02-19T15:30:00Z","data":{"messageId":"msg_xyz","from":"dsp@anthropic.com","subject":"MCP spec review"},"cursor":"historyId_99842","_meta":{"io.modelcontextprotocol/subscriptionId":1}}}
```

| Aspect | Streamable HTTP | stdio |
| - | - | - |
| Framing | SSE `data:` frames | Newline-delimited JSON on stdout |
| Concurrent streams | One TCP connection each on HTTP/1.1 | All share stdout |
| Client cancellation | Abort the request stream | `notifications/cancelled` |
| Final result | Only when the server initiates the close | At the server's discretion |

**Scaling.** A client MAY keep one stream open per subscription, opening a new stream to add a subscription and cancelling a single stream to remove one. Over HTTP, a large number of subscriptions effectively requires HTTP/2 multiplexing.

**Closing.** The final response is `StreamEventsResult`, modeled on `SubscriptionsListenResult`. It contains `resultType` set to `"complete"` and the subscription ID in `_meta`, and exists to satisfy the JSON-RPC rule that every request gets a response. Clients MUST NOT rely on seeing it.

**Liveness.** Clients SHOULD NOT use their default request timeout for `events/stream`. The server's periodic heartbeat notification serves as the liveness signal. After three times the granted `heartbeatMs` with no message, counted from the `notifications/events/active` confirmation, a client SHOULD consider the stream dead and reconnect with its cursor. On stdio, end of file on stdout already exposes a dead server. The heartbeat there only advances the cursor, and the server MAY grant a longer interval.